The `scope` parameter, for example `tickets:read`, states the permissions requested with a Claude Managed Agents workload authorization grant (a short-lived agent JWT, in beta and available by request). As the authorization server operator, you tell each customer which scopes to request. On every token request, check that the caller is allowed those scopes. The parameter might be absent, and in that case you check the caller against your default scope.